`bedrock_entrypoint.py` initializes the container in Anthropic's archived riv2025-long-horizon-coding-agent-demo, a system that builds full-stack applications from GitHub issues. On start, it fetches the GitHub token from AWS Secrets Manager, clones the harness repo (the codebase that runs the agent), sets up SSH and installs a post-commit git hook. The agent loop comes next, in `claude_code.py`. That file loads `BUILD_PLAN.md`, the specification of the app, together with the system prompts. It sends the initial message to Claude via the Claude Agent SDK and then runs an async loop that processes tool calls.